The cold-start-interview skill, the professor's setup step in the legal-clinic plugin of Anthropic's claude-for-legal repository, lists replacing a clinic's existing case management among the things it does not do. If a law school clinic uses Clio, the plugin works alongside it. The skill describes a Clio MCP integration as "an open integration question" and points readers to the `.mcp.json` file.